**Reversed date range: empty list or error?**

*Users of our dashboard sometimes pick an end date before the start date. I expected the Claude Compliance API local session list to return zero rows.*

It returns a 400 `invalid_request_error` instead. On `GET /v1/compliance/apps/sessions/local`, when you send a lower bound (`created_at.gte` or `created_at.gt`) together with an upper bound (`created_at.lt` or `created_at.lte`), the upper one must come after the lower one. Equal values pass only for `created_at.gte` paired with `created_at.lte`. The message names both parameters, for example:

```text
created_at.lt must be strictly after created_at.gte.
created_at.lte must be at or after created_at.gte.
```

To fix the request, move the upper bound later than the lower bound, or leave one of the two bounds out.